The weekly metrics of a flashcard startup include "users who disconnected us", counted from every failed renewal of a Claude login. The number looks too high, and several students on the list say they changed nothing in their Claude settings.

The count rests on a wrong reading of `invalid_grant`. In Sign in with Claude (beta), an expired or replaced refresh token gets the same error as a sign-in connection, the lasting app-to-account link, that the user ended by unlinking. Replacement happens when a student signs in again with offline access: the connection keeps its ID, and the earlier tokens end. Clicking **Log out of all devices** on claude.ai is another possible cause.

The startup should store only each student's newest refresh token and stop counting the error as an unlink. On `invalid_grant`, it treats the student as signed out and sends them to sign in again with offline access.